Applying a change is how a new route or setting gets deployed to a Claude Enterprise MCP tunnel install. Helm users have one extra consideration: when the install must operate at the tunnel client limit, its rollout strategy needs to be changed. A related housekeeping task is removal, which is what to do with a tunnel once you retire it.